If being web-scalable ranks high among the goals for a service that routes support tickets with Claude, compare the two ways tickets can reach it. Your code can pull the newest tickets on a schedule, or the support ticket system can trigger your code with webhook events. Webhook triggering is the more web-scalable choice, and accepting it means exposing a public endpoint. That option is the push-based approach to Claude ticket routing.